**Worked example: a briefing before an outside counsel call**

Consider an in-house lawyer who uses the `litigation-legal` plugin from Anthropic's claude-for-legal repository and has a call with an outside firm coming up. The plugin's `matter-briefing` skill is designed for this moment, and also for preparing an update to the general counsel (GC). It delivers a deep briefing on one matter: current posture, what's changed, the next deadline, open questions and a risk re-assessment check.

The lawyer asks to be briefed before the call but names the matter loosely, and two active matters could fit. The skill, invoked as `/matter-briefing [slug]`, requires the slug that identifies the matter. Its instruction for an ambiguous or missing slug is to have the user pick from a list of active matters, so the lawyer selects one.

Suppose the matter's `last_updated` date is 45 days old. That exceeds the skill's threshold of 30 days, so Claude is told to flag the briefing as stale at the top. It is also told to suggest running this command after the meeting to capture what was discussed:

```
/litigation-legal:matter-update [slug]
```

The body then follows the template: a one-paragraph summary (naming the pivot fact if one is captured), what's changed recently, what's next (immediate deadline, upcoming milestones, decisions pending), exposure, internal owners, the risk re-assessment check, open questions and "For the conversation."

That last section appears here because the lawyer stated a purpose. It is tailored to the call, with questions to ask, decisions to get and updates to extract. Had the lawyer said only "where are we on [matter]", the section would be omitted.